A ski resort's lift-status chatbot uses Claude Platform on AWS. The developer's laptop has several sets of credentials on it, and she cannot say which set the bot picks up. Her workaround is to delete all but one before every test run.

The order in which credentials are chosen is called credential precedence, and it is documented for Claude Platform on AWS at `https://platform.claude.com/docs/en/build-with-claude/claude-platform-on-aws.md`. She reads the order there and arranges her setup to match it.

That page also holds the rest of the connection setup. It shows the `AnthropicAWS` client in each SDK language, and it covers SigV4 authentication, short-term API keys, `workspace_id` and the region requirements. Before the bot goes live, she checks its workspace and region settings against the same page. The Amazon Bedrock pages describe other routes, whose clients are `AnthropicBedrockMantle` and `AnthropicBedrock`.